**Which terminal do I use to bring up the rest of the Compose stack after a restore?**

*I'm new to this and partway through restoring a backup of self-hosted Claude Managed Agents on Docker Compose. Only `cma-server` is up, and I have two terminals open, one of them set up as a client of the server. What do I run next, and where?*

Start any workers that you stopped earlier. Then go to your first terminal and start the remainder of the stack, sandboxes included:

```bash
docker compose up --build -d
```

Avoid the second terminal, the one you pointed at the server as a client. Running `docker compose` there would pass your client's variables to the server.

This step permanently deletes `/workspace` files for sessions created since the backup, so copy what you need beforehand.